Half the staff at a public relations firm already dabble with assorted AI tools, and the managing partner asks whether scattered experiments are enough or whether the firm needs one organized plan. An executive at TRY, Norway's largest communications group, described reaching that point. In Anthropic's case study, Kaare Øystein Trædal, CCO at TRY, said: "We were already experimenting with AI tools across the organization, but recognized the need for a more structured, enterprise-wide approach." TRY therefore did not start from zero; experimentation came first, and what was missing was structure covering the whole organization. TRY evaluated several AI solutions and selected Claude Enterprise, and the case study reports over 50 use cases implemented across creative, strategy and technical teams.